A language tutor named Aiko sells her own grammar workbook and believes a Claude user is reproducing its exercises. Her draft complaint to Anthropic says only that "my stuff is being copied on your site" and is signed with her first name.

That draft lacks three things that a written copyright infringement claim to Anthropic must include. It has to describe the copyrighted work she alleges was infringed, in her case the workbook and its exercises. It has to describe where on the platform the allegedly infringing material is located. It also has to give her contact information, such as her address, telephone number and e-mail address.

Aiko should add all three, along with the other required parts: a physical or electronic signature, a good-faith belief statement, and a statement of accuracy and authority made under penalty of perjury.